Accepting terms for Claude Opus 5.6 happens in one of two places when you set up data sharing, the setting on Claude Models on Google Cloud (Google managed) that lets Anthropic access your prompts to the model and its responses. Either path follows the project's consent to the Advanced AI Safety Addendum in Model Garden. Without a private offer, the model card's **Enable** button leads to questions and terms to accept. Holders of a private offer accept it in Cloud Marketplace instead, then enable the model's location through the `enableModel` API.